A missing email address or display name in a spend-limit row does not prove that the account was deleted. The email is also null for an unavailable account, and the name is null for an unavailable account or one without a name set. Deletion is signalled by the Boolean `deleted`, which is true in that case only. These fields, `email_address`, `name` and `deleted`, sit under `items.actor.user_actor` in the `anthropic_effective_spend_limits` data source of the Anthropic Terraform provider.

```hcl
data "anthropic_effective_spend_limits" "report" {}

output "deleted_flags" {
  value = [for r in data.anthropic_effective_spend_limits.report.items : try(r.actor.user_actor.deleted, null)]
}
```